A founder of a twelve-person design studio has just decided to hire her first operations lead and has never written the letter that makes a job official. The `/draft-offer` command covers this job. It belongs to the HR plugin, `human-resources`, in Anthropic's `anthropics/knowledge-work-plugins` GitHub repository, and it drafts a complete offer letter for a new hire, with compensation details and terms. The plugin is designed primarily for Cowork, Anthropic's agentic desktop application, and also works in Claude Code. She installs it first:

```bash
claude plugin marketplace add anthropics/knowledge-work-plugins
claude plugin install human-resources@knowledge-work-plugins
```

The command's usage line is:

```
/draft-offer $ARGUMENTS
```

Its argument hint is `<role and level>`, so in place of `$ARGUMENTS` she types the position and its seniority, such as a senior operations lead.